**Legacy ZDR and EFS are both labeled zero data retention. What do you gain and give up with each?**

They differ in three areas: model access, monitoring, and storage.

Legacy Zero Data Retention (Legacy ZDR) gives limited model and capability access. It has no automated safety monitoring, and Sealed Safety Data (encrypted prompts, responses, and model reasoning) is not retained at all.

Enterprise Frontier Safeguards (EFS), in beta for eligible organizations, is the form of ZDR that gives access to Claude's most capable models, such as Claude Fable 5.2. Anthropic runs automated safety monitoring on it, and the Sealed Safety Data is stored in a bucket in your own cloud account. EFS widens the models you can use, and it adds monitoring and a bucket that you provide.